Kwame is building a mod for Claude Code in a local folder and opens an interactive session with the `--plugin-dir` flag to try it. One of his hooks doesn't seem to fire, and he wonders which log file to dig through.

He can look at the conversation on screen instead. His session hot-reloads a plugin directory, and in that kind of session Claude Code reports a mod problem as a dim line in the transcript. The line names the mod and covers cases such as a code error that stops it from loading, a skipped hook, or a refusal by another mod.

Two kinds of session behave this way: an interactive session started with `--plugin-dir`, like Kwame's, and a session where hot reloading is on for mods Claude wrote. Kwame scrolls back through the transcript and looks for a dim line carrying his mod's name.